# Decision guide: moving to a gateway while signed in to claude.ai

You already use Claude Code with a claude.ai login, and your organization now wants requests to go through its LLM gateway, a proxy in front of the model provider. After you set the gateway variables for the CLI or the VS Code extension, the remaining work depends on your situation.

**Is your credential in `ANTHROPIC_AUTH_TOKEN`?** Nothing remains to be done. The token takes the place of your claude.ai login right away.

**Is it in `ANTHROPIC_API_KEY`?** The key needs your approval. Before sending any message:

1. Set the key and `ANTHROPIC_BASE_URL` in your shell.
2. Run `claude`.
3. Approve the key when Claude Code asks.

Interactive sessions and the VS Code extension go on using the claude.ai login until that approval is given.

**Did startup print an auth-conflict warning that names two sources?** The warning lists a step for each choice of credential; follow the one for the credential you want. Afterward, `/status` tells you which source is active.

**Do you want the saved login removed?** Run `/logout`. It has a side effect for API key users: the key's approval is cleared along with the login, so a gateway key in `ANTHROPIC_API_KEY` has to be approved once more.

| Situation | Action |
| :- | :- |
| `ANTHROPIC_AUTH_TOKEN` set | None |
| `ANTHROPIC_API_KEY` set | Export, run `claude`, approve |
| Auth-conflict warning | Follow its listed step, check `/status` |
| After `/logout` with an API key | Approve the key again |